**`ant apply --yes` as the owner's approval**

`ant apply --yes` makes the Anthropic CLI (2.18.0 or later) carry out its plan for Claude Managed Agents files in a shell that has no terminal. Leave the flag off in such a shell and the command prints the plan, exits and changes nothing. The flag stands for the approval of the person who owns the resources, given once they have reviewed the dry-run output.

```sh
ant apply --dry-run -v agents/summarizer.md   # review this first
ant apply --yes agents/summarizer.md          # only after the owner agrees
```